**Q: Does Anthropic's Small Business plugin keep a list of known QuickBooks problems anywhere?**

It does. The file is `small-business/shared/quickbooks-report-traps.md` in Anthropic's `anthropics/knowledge-work-plugins` GitHub repository. Titled "QuickBooks report traps," it documents seven ways a QuickBooks tool "will hand you a confident, wrong number."

The rules in it are mandatory across the plugin, which gives Claude skills for small business finance, sales, marketing, operations and hiring. Every skill that calls any QuickBooks tool, whether for reports, aging or payroll, must apply every rule in the file. A skill pulling a receivables aging report is held to all of the rules, not only the one about aging.